The `rfq-to-quote` skill in Claude for Manufacturing lists in its description the requests that it is meant for. They are "run the RFQ chain," "take this RFQ all the way to a quote," "quote this end to end," and "quote this from the drawing." It also applies when someone names an inquiry and asks for the full workflow. RFQ stands for request for quote, the customer inquiry that starts the chain.